While cleaning up an old repository for a veterinary clinic's appointment assistant, a developer finds `claude-opus-4-7` hard-coded in the configuration. The assistant still answers normally, so she wonders whether the string is outdated or safe to leave alone.

That string is the Claude API model ID for Claude Opus 4.7, which was released on April 16, 2026. Claude Opus 4.7 is now a legacy model. Legacy does not mean switched off: the model is still available, which is why her requests keep succeeding. It has, however, been superseded. Claude Opus 5.6 is the current Opus model, and developers on Claude Opus 4.7 should consider migrating to it. She can leave the assistant running today and plan the move with Anthropic's Claude Opus 5.6 migration guide, which covers what changes when coming from Claude Opus 4.7.